During a cleanup, an office manager at a fintech firm deletes an old user group called "mobile-contractors". Days later a contractor says that Claude Code no longer has the team's configuration, and Sam, the platform engineer, finds no edit to the configuration itself.

The explanation lies in how Claude Code's group-based managed settings work. A settings profile is assigned to a group, and when a group with an assigned profile is deleted, the profile no longer applies through that group. The Claude Compliance API records this event as its own activity type, `org_claude_code_managed_settings_assignment_deactivated`.

```http
GET /v1/compliance/activities?activity_types[]=org_claude_code_managed_settings_assignment_deactivated
```

The type name has the singular `assignment`, unlike `org_claude_code_managed_settings_assignments_updated`, which records a replacement of the whole list. Deleting a profile is yet another type, `org_claude_code_managed_settings_profile_deleted`.